Two workspaces can have misuse findings reviewed by different people. In one on Anthropic-managed storage with Anthropic Human Review on, a small, specialized Anthropic team can examine the findings. In one on Enterprise Frontier Safeguards (EFS), which is in beta, Anthropic Human Review is never on and the review falls to your own team. The findings in both cases come from automated safety monitoring, the systems that check for patterns of misuse over many requests.